**Q: I'm adding egress rules around our Claude apps gateway. It already guards against cloud metadata access, so should I block the metadata server completely?**

Only if the gateway doesn't get credentials from it. When the Claude apps gateway uses instance-metadata credentials, such as workload identity, your own egress controls must let it reach the metadata server. The built-in server-side request forgery (SSRF) guard has a narrower job: it keeps the gateway's requests to your identity provider, your OTLP collectors, and `provider: anthropic` upstreams from being redirected to cloud metadata endpoints. Check how the gateway authenticates before writing the rule, and leave the metadata server reachable whenever instance-metadata credentials are in use.